# Result fields in the Claude Agent SDK's streaming input mode

The Claude Agent SDK runs an agent through its `query()` function. In streaming input mode, a single `query()` call carries several user turns, and the SDK emits a separate result message for every turn. The fields on those results have different scopes, so they are read differently.

The `usage` field is the narrowest. It reports tokens for the one turn that produced the result, and within that turn it counts the main agent loop alone. Tokens consumed by subagents that the turn launched are absent from it.

By contrast, `total_cost_usd` and the per-model breakdown (`modelUsage` in TypeScript, `model_usage` in Python) are cumulative. Each result holds the running total for the whole call up to that point. When the call resumed an earlier session, the spend restored from that session is part of the figure too. Summing these fields over all results therefore counts early turns repeatedly. In a call where the app never sends `/clear`, `/reset` or `/new`, the latest result is the call total.

Those three commands are the only events inside a `query()` call that restart the running totals. After `/clear`, that turn's own result arrives with a new `session_id` and reflects only what has run since the reset. Results that follow continue counting from the same point.

The result message is typed `SDKResultMessage` in TypeScript and `ResultMessage` in Python. Its `total_cost_usd` is an estimate computed on the client, not authoritative billing data. It suits development insight and approximate budgeting, and it shouldn't be used to bill end users or to trigger financial decisions.